`org_directory_sync_add_initiated`, `org_directory_sync_activated` and `org_directory_sync_deleted` are the Claude Compliance API activity types for an organization's directory sync: setup was initiated, sync was activated, and sync was deleted. Resyncs use three other types. `org_directory_resync_started` means a resync was started asynchronously, `org_directory_resync_completed` means it completed successfully, and `org_directory_resync_failed` means it failed. `GET /v1/compliance/activities` can filter on any of them.